Not every model in a sweep accepted the same parameters as of early 2026. Effort, sent as top-level `output_config: {"effort": ...}`, applied to `claude-sonnet-4-6` and `claude-opus-4-7` but had no counterpart on `claude-haiku-4-5`. The `max` level was available on Opus 4.6 alone at the time, so it stayed off the grid without a user request. Adaptive thinking was not accepted by `claude-haiku-4-5` either, and its cell with thinking on used `{"type": "enabled", "budget_tokens": 4096}` instead. These exceptions are recorded in `references/sweep.md`, the sweep guide of the eval-audit-and-sweep Claude Code skill.